# Questions and Answers on Zoom Webhook Events in the Zoom Plugin for Claude

*I'm poking around the Zoom plugin for Claude. Is there a list somewhere of the notifications Zoom can push to my app, and how is it organized?*

There is. The Zoom plugin is a partner-built Claude plugin kept in the GitHub repository anthropics/knowledge-work-plugins, and it includes a webhooks skill. That skill has a reference file, `references/events.md`, which catalogs the webhook events Zoom sends when something happens. The file sorts them into four groups: meeting events, recording events, user events and webinar events. Each group appears as a table that pairs an event name with a short description of what it signals.

*How are Zoom webhook events named? Any convention?*

In the webhooks reference of the Zoom plugin for Claude, every event name has the form `resource.action`. The part before the dot says what kind of thing the event concerns, and the part after it says what happened to it. So `meeting.started` reports a meeting starting, `recording.completed` concerns a recording, `user.created` reports a new user, and `webinar.ended` reports the end of a webinar. Actions of more than one word use an underscore, as in `meeting.participant_joined`.

*My assumption is that Zoom fires separate events for creating, changing, deleting, starting and ending a meeting. Do I have that right?*

Yes. The Zoom plugin's webhooks reference, `references/events.md`, lists five events that follow a meeting through its lifecycle, one for each step you named. `meeting.created` is sent when a meeting is created, `meeting.updated` when it is updated, and `meeting.deleted` when it is deleted. `meeting.started` and `meeting.ended` mark the start and the end of the meeting. Creating a meeting and starting it are therefore reported as different events.

*I'm new to this and want my little attendance tool to notice people coming in and out of a Zoom call. Which events should I be looking at?*

Two meeting events in the Zoom plugin's webhooks reference cover this. According to that reference, Zoom sends `meeting.participant_joined` when a participant joins a meeting, and it sends `meeting.participant_left` when a participant leaves. Both sit in the meeting group alongside `meeting.started` and `meeting.ended`, but those two describe the meeting as a whole, whereas the participant events describe individual people arriving and departing.

*I figured Zoom only tells you when someone begins sharing their screen, and you have to work out yourself when they stop. True?*

No, both ends of a screen share have their own event. The webhooks reference in the Zoom plugin for Claude says that Zoom sends `meeting.sharing_started` when a screen share starts in a meeting and `meeting.sharing_ended` when that share ends. Both belong to the meeting group of events, so the names carry the `meeting.` prefix, and the action word is `sharing`.

*Full list of recording events?*

The Zoom plugin's webhooks reference names seven. Four of them track the recording as it is being made: `recording.started`, `recording.stopped`, `recording.paused` and `recording.resumed`. The other three describe its state afterward: `recording.completed`, for a recording ready for download, `recording.trashed`, for one moved to the trash, and `recording.deleted`, for one permanently deleted. All seven appear in the recording table of `references/events.md`, the events file of the plugin's webhooks skill.

*I'm building something that fetches recordings after calls. I was planning to start the download on `recording.stopped`, since that's when the recording is done, right?*

That is the wrong event for the job. In the webhooks reference of the Zoom plugin for Claude, `recording.stopped` is described only as the recording having stopped. The event that means a recording is ready for download is `recording.completed`. The reference lists the two as separate recording events, and it attaches download readiness to `recording.completed` alone, so that is the one a downloader should wait for.

*Just checking my reading: a trashed recording and a deleted recording are two different things as far as Zoom webhooks go?*

They are. The Zoom plugin's webhooks reference gives each its own event and its own meaning. `recording.trashed` tells you that a recording was moved to the trash. `recording.deleted` tells you that a recording was permanently deleted. The word "permanently" appears only in the description of `recording.deleted`, which is what separates it from the trash event in the reference's table of recording events.

*We keep an internal directory of our Zoom users and I'd love to stop refreshing it by hand. What does Zoom report about users?*

The Zoom plugin's webhooks reference lists five user events. `user.created`, `user.updated` and `user.deleted` report a user being created, updated and deleted. `user.activated` and `user.deactivated` report a user being activated and deactivated. Note that deactivation and deletion come through as separate events in this list, so a directory that listens for user changes can tell the two cases apart by the event name.

*I've handled meeting webhooks for years. Webinars just reuse the `meeting.*` names for start and end, don't they?*

Not in the Zoom plugin's webhooks reference, which gives webinars their own group with their own prefix. It lists five webinar events: `webinar.created`, `webinar.updated`, `webinar.deleted`, `webinar.started` and `webinar.ended`. The actions match the five meeting lifecycle events, such as `meeting.created` and `meeting.ended`, but the resource part of each name is `webinar`, so a webinar starting is reported as `webinar.started`.

*What does the body of one of these Zoom events look like at the outermost level?*

As the webhooks reference of the Zoom plugin for Claude shows it, an event is a JSON object with three top-level fields. `event` holds the event name, `event_ts` holds a number, and `payload` holds a nested object. The reference's sample is a `meeting.started` event:

```json
{
  "event": "meeting.started",
  "event_ts": 1234567890,
  "payload": {
    "account_id": "account_id",
    "object": {
      "id": "meeting_id",
      "topic": "Meeting Topic",
      "host_id": "host_user_id",
      "start_time": "2024-01-15T10:00:00Z"
    }
  }
}
```

*When a meeting starts, I expect the meeting's topic and host to be tucked inside a nested object in the payload rather than at the top. Correct?*

Correct. In the Zoom plugin's webhooks reference, the `payload` of an event contains `account_id` and an `object`. For the sample `meeting.started` event, that `object` carries four fields: `id`, `topic`, `host_id` and `start_time`. The `payload` value from that sample is:

```json
{
  "account_id": "account_id",
  "object": {
    "id": "meeting_id",
    "topic": "Meeting Topic",
    "host_id": "host_user_id",
    "start_time": "2024-01-15T10:00:00Z"
  }
}
```

Those four fields are what the reference shows for `meeting.started` specifically.